A QA engineer opens throwaway Claude Code sessions with `claude --worktree` to read through code and ask questions, and he had planned a weekly chore to delete the leftover folders and branches. For these look-only sessions, the chore turns out to be mostly unnecessary.

Each such session runs in a git worktree, a separate working directory on its own branch. If Claude created the worktree with git and it is clean when he exits the interactive session, Claude removes both the worktree and its branch automatically. Two cases get a question instead of silent removal: a session he named, and a session he resumed in an existing worktree on Claude Code v2.1.359 or later. Clean ignores gitignored files such as `.env`, so he copies those out first. Sessions started with `--worktree --tmux` or run with `-p` leave their worktree on disk.